**Q: I assumed that once a user quits Claude Desktop, nothing in their SSH remote session resumes until they reopen it. Does pushing a new managed configuration change that?**

It can. After a change to your managed configuration, Claude Desktop may be unable to rejoin the Claude Code engine running on the SSH host, and it can then replace that engine, even while a turn is in progress. Starting with Claude Desktop 5.11492.0, the app can go on to continue that turn, including when the user had quit the app earlier and never reopens the session. The continued turn keeps the session's permission mode as far as the new configuration allows, so in auto mode or bypass permissions mode Claude can run commands without asking.